**Q: Where do the ideas in cwc-long-running-agents come from? I'd like some background reading.**

Two Anthropic engineering posts supply the patterns in the anthropics/cwc-long-running-agents repo. The earlier one is "Effective Harnesses for Long-Running Agents" (Nov 2025), at https://www.anthropic.com/engineering/effective-harnesses-for-long-running-agents. The later one is "Harness Design for Long-Running Application Development" (Mar 2026), at https://www.anthropic.com/engineering/harness-design-long-running-apps. The repo, which was built as a take-home for Code with Claude 2026, turns those patterns into short example hooks and an evaluator subagent that you can open, read and adapt to your own project.